An entry in the `updates` array of a `platform_telemetry_destination_updated` activity, which the Compliance API returns from `GET /v1/compliance/activities`, has three fields. Its `type` names the telemetry destination field that changed and takes one of five values: `endpoint_url`, `traces_content_mode`, `traces_endpoint_url`, `workspaces` or `unspecified`. The strings `previous_value` and `current_value` hold the earlier and the new value.

```json
{
  "type": "workspaces",
  "previous_value": "all",
  "current_value": "include"
}
```